Getting status-request drafts for outside counsel every week takes either a scheduled-tasks integration or a person who remembers to start the run. Because no such integration ships with Anthropic's litigation-legal plugin (from the claude-for-legal GitHub repository), the recommended approach is a repeating reminder, such as a Monday morning calendar entry. When it comes up, the user invokes `/litigation-legal:oc-status`, which starts the `/oc-status` skill built for that weekly cadence.